Marcus manages accounts for a mortgage lender's several hundred employees, and he has one worry about handing that work to a chat window. A loosely worded request might trigger a harmful change before he has a chance to notice the mistake.

nCino Mortgage Admin MCP, the Claude marketplace plugin for managing nCino Mortgage users and org structure, has a safeguard for this case. Its listing states: "Destructive actions are flagged so Claude prompts for confirmation before they run." The mechanism has two parts. The plugin marks an action as destructive, and Claude then asks the administrator to confirm it. The order matters for Marcus, because according to the listing the prompt comes before the action runs. When a request of his leads to a flagged action, he gets the chance to check it first.